A student filling in a sentence on paper needs a gap long enough for the missing words. A single word calls for about 2 inches, a phrase gets whatever remains of the line, and younger students are given more length. The gap counts as real room to write rather than a marker that something is missing. Claude follows this sizing for in-sentence blanks under the Design canvas guide of the `k12-lesson-plan-creation` skill in anthropics/k12-teacher-skills.